Creating, updating or deleting a Zoom meeting through the API, changing a meeting's status, generating its invite links or turning an existing meeting into a template are all management actions. Under Zoom's classic OAuth scopes they belong to a pair of scopes with matching API lists. For the user's own meetings ("View and manage your meetings") the scope is `meeting:write`; for everyone's ("View and manage all user meetings") it is `meeting:write:admin`. The Zoom plugin for Claude in anthropics/knowledge-work-plugins documents both.